Each answer from an AI model teaches the user something, and that lesson belongs in the next prompt. A business owner who notices that a response about licensing was overly general, for example, can revise the request with more detail and ask again. Claude Academy's AI Fluency for Small Businesses course means this when it calls the Description-Discernment loop, its cycle of describing a request and judging the result, iterative.